**Resuming a turn that ends too soon in Rust**

When a turn stops early, the client of the Anthropic SDK for Rust can resume it. This capability came with version 0.5.0 on 2026-12-22, through two client additions named `beta_max_resumes` and `beta_resume_if`. Streaming code got a change in that release as well: the beta streaming accumulator started building `incomplete_content`.